Can a home-renovation estimator promise customers a message the moment each contractor quote arrives? Its developer has already added a tool that lets Claude message the customer, and answers each pause with the recommended wording.

With async tools on the Claude Messages API, the honest answer is no. Slow calls are answered with `status: "running"`, and Claude calls `wait` when it has nothing else to do until a result arrives. A tool that sends the user a message and the text recommended for answering a `wait` call both make it more likely that the application gets Claude's reply or report. Claude can still write text and then call `wait`, and on some models that text comes back as a `thinking` block that's empty at the default `thinking.display`. Model choice matters too: the recommended wait-answer text helps less on Claude Fable 5 than on the other models.